**Unchecked hosts with Claude Desktop's built-in SSH client**

An unchecked host is one that Claude Desktop's built-in SSH client connects to without checking its key. Three conditions in the host's `~/.ssh/config` entry must all hold: `StrictHostKeyChecking no` is set, `UserKnownHostsFile` is `none` or `/dev/null`, and no `RevokedHostKeys` is set.

```
StrictHostKeyChecking no
UserKnownHostsFile /dev/null
```

For such a host the app shows no password or one-time code prompt, so users need a key or the SSH agent to sign in.